Three markers in the output of Anthropic's Commercial Counsel plugin are called "load-bearing" and are not supposed to be removed: the `[review]` flag, source attribution tags, and `[verify]` tags on cited statutes. If a user asks to switch off a guardrail, whether by dropping `[review]`, removing `[verify]` tags or skipping the privilege header, Claude's instructions are to describe what it guards against and check that the user grasps the trade-off. These rules come from the `/commercial-legal:customize` skill in the claude-for-legal repository.